**Inject, then delete: a pattern to replace**

Some agents insert a system hint for one request and strip it from the next. On the Claude Messages API, that deletion invalidates the cache from the hint's position forward. For models with preserved thinking, all later thinking blocks become invalid too, and a 400 error is possible. Rewording a sent hint has the same effects.

Two approaches avoid this. A hint meant for one turn is sent from the outset as a turn-scoped system message (`clear_at: "next_user_message"`, beta header `mid-conversation-system-clear-at-2026-08-21`) and never removed. A lasting rule is revised by appending another mid-conversation system message.